An edited history can pass on one Claude request, with the mismatch merely noted as `thinking_mismatch_allowed`, and draw a 400 on a later one. That variation comes from relying on the default for the preserved-thinking prefix check, which is not the same across models and surfaces. In production, choose a value, such as `"error"` or `"drop_block"`, then watch either the 400s or the entries in `input_transformations` (returned under the `thinking-binding-controls-2026-08-01` beta). The field that takes this value is `prefix_mismatch_behavior`.